Each month Grace, who oversees a group of portfolio companies at a private equity firm, receives results from every business in a different layout. She lines them up against the budgets by hand and rewrites the report for the partners. Portfolio monitoring is one of the financial workflows that Claude for Financial Services supports, and it covers three things Grace does manually: tracking performance metrics, comparing actual results to budgets and creating standardized reporting. She can give Claude the monthly results and the budgets, ask for an actual-versus-budget comparison for each company, and request a report that presents every business in the same standard form for the partners to read.